`VERTEX_REGION_CLAUDE_*` environment variables override the region for an individual model when Claude Code uses Google Cloud's Agent Platform. For Opus and Sonnet models, the version number precedes the family name:

```text
VERTEX_REGION_CLAUDE_3_5_SONNET   VERTEX_REGION_CLAUDE_3_7_SONNET
VERTEX_REGION_CLAUDE_4_0_OPUS     VERTEX_REGION_CLAUDE_4_0_SONNET
VERTEX_REGION_CLAUDE_4_1_OPUS
VERTEX_REGION_CLAUDE_4_5_OPUS     VERTEX_REGION_CLAUDE_4_5_SONNET
VERTEX_REGION_CLAUDE_4_6_OPUS     VERTEX_REGION_CLAUDE_4_6_SONNET
VERTEX_REGION_CLAUDE_4_7_OPUS     VERTEX_REGION_CLAUDE_4_8_OPUS
VERTEX_REGION_CLAUDE_5_OPUS       VERTEX_REGION_CLAUDE_5_SONNET
VERTEX_REGION_CLAUDE_5_5_OPUS     VERTEX_REGION_CLAUDE_5_5_SONNET
VERTEX_REGION_CLAUDE_5_6_OPUS     VERTEX_REGION_CLAUDE_5_6_SONNET
```

Claude Opus 4 and Claude Sonnet 4 are written as `4_0`, while Claude Opus 5 and Claude Sonnet 5 are written as plain `5`.